Downloading the dataset, creating embeddings and reaching the database each take a credential in the Claude and MongoDB RAG notebook from the Claude Cookbook (March 2024, Python). These values live in Google Colab secrets under the names `HF_TOKEN` (Hugging Face), `VOYAGE_API_KEY` (VoyageAI) and `MONGO_URI` (MongoDB cluster). The notebook's helper `download_and_combine_parquet_files` takes a list of Parquet URLs plus the Hugging Face token and produces `combined_df`. Each secret is retrieved with `userdata.get`.

```python
hf_token = userdata.get("HF_TOKEN")
combined_df = download_and_combine_parquet_files(parquet_files, hf_token)
vo = voyageai.Client(api_key=userdata.get("VOYAGE_API_KEY"))
mongo_uri = userdata.get("MONGO_URI")
```